**How to set up notifications for a Claude Code project**

In a Claude Code project (public beta on Pro, Max, Ultra, Team, and Enterprise plans), Claude coordinates work from one conversation and runs each task in its own thread. How you learn that something happened depends on where you use the project.

**In the Claude desktop app**

1. Start from the defaults. A notification appears when Claude posts in the project conversation, when a thread hits an error, or when a thread needs your input. None appears while you're viewing the project.
2. To change this for one project, choose **Notifications** in the project's sidebar menu. From there you can add a notification each time a thread finishes a turn, or turn that project's notifications off.

**In a browser**

Check the side panel button at the top right of the project, which opens the Overview pane that tracks threads. While that pane is closed, the button shows a dot when a thread is waiting on you.

**On your phone**

1. Open **Settings > Notifications** in the Claude mobile app.
2. Turn on the **Projects** setting. It notifies you when one of the project's threads asks you a question.

If nothing arrives on the phone, try these:

* Switch the **Projects** setting off and on again.
* At claude.ai/code, open the project's **Project settings > Notifications** and set **Phone and web** to **Only when I'm needed**.
* Move to another browser tab or app on your computer. Your phone might not be notified of new questions while you're using the project there.